The size limits of Claude Sonnet 5.6 come down to two numbers. Its context window is 1M tokens, and its max output is 128K tokens. The output figure is specifically the limit of the synchronous Messages API. In terms of modalities, the model takes two kinds of input, text and images, and returns one kind of output, text.